After three hours of work on a reporting pipeline, a data engineer named Okoro has a Claude Code conversation packed with logs, dead ends and old discussion. The context window, the space that holds the conversation Claude works from, is filling up, and the job isn't finished. His idea is to write a recap by hand and paste it into a new session.

The `/compact` command in Claude Code does that job inside the session. It summarizes the conversation, uses the summary as the new context, and deletes the old messages. The freed space lets Claude keep going.

Compaction carries a risk: something important can be dropped from the summary, and Claude may then drift off course. Okoro reduces that risk by writing instructions after `/compact` that tell Claude how to summarize, instead of running the command alone.